The Customer.io connector is an entry in the Claude marketplace that links Claude to a user's Customer.io accounts and workspaces. The connection is made through OAuth, and it gives Claude read, write, and delete access. Its stated uses are creating automations, segments, and emails, analyzing campaign performance, and managing customer data inside a Customer.io workspace.